Hannah teaches a programming bootcamp and builds a Claude Code plugin for her students. She wants it to check that tests were run whenever code changed, and her existing script for this has become hard to maintain.

A ready pattern appears in the plugin-dev toolkit's hook migration guide (anthropics/claude-plugins-official). Its example migrated `hooks.json` includes a `Stop` hook with matcher `"*"` and `"type": "prompt"`. A prompt hook expresses its check in natural language for an LLM, in place of a command hook's script.

```json
{
  "Stop": [
    {
      "matcher": "*",
      "hooks": [
        {
          "type": "prompt",
          "prompt": "Verify tests were run if code was modified"
        }
      ]
    }
  ]
}
```

In the guide's example this entry sits alongside two `PreToolUse` prompt hooks, and the plugin's old scripts, including `check-tests.sh`, move to `scripts/archive/` or are deleted.